**`disableNonessentialServices`: artifacts, Excel previews and spellcheck**

`disableNonessentialServices` ("Block nonessential services"), when turned on in Claude Desktop on 3P (third-party deployments), changes several features. Artifacts still render locally, but without online videos. Excel files in the Code tab preview only through Claude's workspace, which is the local VM. Spellcheck underlines are off on Linux. One download is not blocked: Windows still downloads a dictionary for a language that it cannot check natively.